Every Monday, a scheduled script at a real-estate listings company pings each Claude model the company uses, just to confirm that it still answers. The developer who wrote it knows the weakness: she learns that a model is gone only after it is gone.

Planning ahead calls for the Claude Platform page "Model deprecations," at https://platform.claude.com/docs/en/about-claude/model-deprecations. It gives the lifecycle status and retirement commitments for every Claude model, so one page covers her whole list.

Take Claude Fable 5.1, which writes the company's listing blurbs. Its status is Active (legacy), it was released on September 1, 2026, and its retirement is not sooner than September 1, 2027. That date is the earliest possible retirement and not a scheduled shutdown. The model is still available, and Anthropic suggests considering a migration to Claude Fable 5.2, the current Fable model.